A game studio's IT administrator, Tomás, wants artists and engineers to install Claude Code plugins from any repository the company publishes under its GitHub organization, `acme-corp`, and from no other marketplace source.

The key for this is `strictKnownMarketplaces`, a managed setting that limits which plugin marketplace sources users can add and install from. Tomás gives it one `github` entry with an owner wildcard, meaning a `repo` value with `*` in place of the repository name, and deploys it in `managed-settings.json`:

```json
{
  "strictKnownMarketplaces": [
    { "source": "github", "repo": "acme-corp/*" }
  ]
}
```

Any marketplace repository in the `acme-corp` organization now passes the allowlist. The wildcard form needs Claude Code v2.1.223 or later. Because the entry has no `ref`, it matches only sources that don't specify one.